**Decision Guide: Choosing Among Four Ando Plugin Skills**

The Ando plugin for Claude includes skills for different team needs. This guide matches common situations to four of them: ando-connect-apps, ando-alert-channel, ando-build-mini-app and ando-coordinate-work.

**Is an app or account not yet connected?** Choose ando-connect-apps. It applies both to first app setup and to adding a required account. Besides connecting the apps an Ando team uses, it settles account ownership and agent access, and it performs a real read to verify permissions.

**Should events from a connected app show up in a channel?** Choose ando-alert-channel, which sets up or refines alerts and event feeds in an Ando channel. Three cases call for it: routing external events to a channel, adjusting filters and delivery, and troubleshooting an existing feed.

**Does a team workflow need triage, structured input, or a shared interactive view?** Those are example workflows for an Ando miniapp, so choose ando-build-mini-app. The skill builds or refines the miniapp and is used to design it, validate it, and publish it to the intended audience.

**Has a discussion produced work that needs owners?** Choose ando-coordinate-work. It converts Ando discussions into next steps, owners, and tasks. Its uses are planning follow-ups, tracking commitments, updating existing work, and drafting and sending agreed coordination messages.

The two app-related skills are easy to confuse. Establishing the connection and its permissions belongs to ando-connect-apps, while ando-alert-channel works with alerts and feeds from apps that are connected.